**How long to wait after being rate limited by the Claude API**

An application that has gone over a Claude API rate limit does not need to guess how long to pause before trying again, because the response states the wait. Exceeding a rate limit returns a 429 error, and a header sent along with that error gives the length of time to hold off. The header to read is `retry-after`.